Why does the silence detector in a greenhouse-monitoring agent flag steps where Claude Fable 5.2 surely had something to report? The developer treats a tool-calling step as silent when it holds no `text` block and no `thinking` block with text, and nudges the model after several such steps. The rule is right, but the request never sets `thinking.display`.

Claude Fable 5.2 returns the updates it writes between tool calls as progress-update `thinking` blocks. At the default display value, `"omitted"`, every `thinking` block is empty, so a step containing an update is indistinguishable from a step without one.

The count has to run with `display: "updates"` (beta, header `thinking-display-updates-2026-08-18`), which returns a short summary of each update, or `display: "summarized"`, which returns the updates along with summarized reasoning. The client should then render the non-empty `thinking` blocks between tool calls.